**Once 1Password is connected, Claude just picks whichever login it wants and uses it without asking me, right?**

No, the decision stays with you. In the 1Password integration for Claude, a beta on Mac announced on July 16, 2026, 1Password steps in when Claude reaches a login during a browser task. It shows you which item Claude requested, meaning which entry stored in 1Password. You then have three choices: approve the request, swap the item, or deny the request. You make that choice with biometrics, so Claude's part is to ask and yours is to allow, change or refuse.